Improving a prompt presupposes having one. Anthropic's prompt engineering guide for Claude counts a first draft among the things a developer brings along, since its techniques are applied to a prompt that someone wants to make better. Consider a developer who has set success criteria for a code review assistant and built tests, but has written no prompt text. That gap can be filled by generating a draft with the metaprompt recipe from the Claude Cookbook.